The `mcp_toolset` entry is where deferred loading is configured for tools that reach the Claude API from MCP servers through the MCP connector. `defer_loading` makes a tool load into context only when Claude discovers it with tool search. Setting it once in the entry's `default_config` covers the whole server, while setting it in the entry's `configs` applies it per tool. For these MCP tools, the flag is not placed on individual tool definitions.